Get Plugin Marketplace (`GET /v1/organizations/plugin_marketplaces/{marketplace_id}`), a Plugins API endpoint of the Claude API for Claude Enterprise organizations, returns a `PluginMarketplace` object. Its example 200 response has ten top-level fields, and `owner` is a nested object containing a `type`:

```json
{
  "id": "marketplace_01HxQ3v9KpZ2mTn8RwLc4Ys7",
  "created_at": "2026-03-14T09:26:53.589793Z",
  "default_installation_preference": "auto_install",
  "last_sync_ended_at": "2026-03-14T09:26:53.589793Z",
  "last_sync_read_sha": "9fceb02d0ae598e95dc970b74767f19372d61af8",
  "name": "engineering-tools",
  "owner": {
    "type": "organization"
  },
  "source": "directory",
  "sync_status": "success",
  "type": "plugin_marketplace"
}
```